**Q: Our fraud review team built a Claude skill. Am I right that the anti-money-laundering team could adapt it instead of starting over?**

Yes, and that pairing is the example Anthropic uses. Its Claude adoption roadmap for financial firms notes that a fraud review workflow and an AML (anti-money laundering) check workflow share most of their structure. The general point is that skills, which encode a team's workflow for Claude, compound across teams over time. One built for a team can be adapted for another when their work shares workflows or structure. Adding a second team usually goes faster than the first, Anthropic says, and the firm's skill library grows.